**The most basic `client.messages.create` call**

`client.messages.create` in the Anthropic TypeScript SDK sends a request to the Claude API and is awaited for the reply. In its most basic form it names the model `claude-sonnet-5`, limits the response with `max_tokens: 2048`, and passes one user message that says hello:

```typescript
import Anthropic from "@anthropic-ai/sdk";

const client = new Anthropic();

const msg = await client.messages.create({
  model: "claude-sonnet-5",
  max_tokens: 2048,
  messages: [{
    role: "user",
    content: "Hello, Claude",
  }],
});
```

The variable `msg` then holds the response, whose `content` is an array of blocks.